At a property management firm, Adaeze reviews pull requests for the tenant messaging app. A colleague has submitted a change that switches the app to `claude-sonnet-5-5`, but the change leaves the ClaudeForFoundationModels dependency at version 0.2.1. She wants to know whether the two fit together before she approves.

They do not line up. In the anthropics/ClaudeForFoundationModels repository, `claude-sonnet-5-5` was added in version 0.2.2, released on 2026-09-28. Version 0.2.1 had come out six days earlier, on 2026-09-22, and the model it added was `claude-opus-5-5`, which has a similar name. Adaeze should ask her colleague to raise the dependency to 0.2.2 in the same pull request, since that is the ClaudeForFoundationModels release that introduced the Sonnet model the change relies on.